**Q: I'm new to the MCP community and curious about interceptors. How often does that group meet, and for how long?**

The MCP Interceptors Working Group holds a working session on a biweekly schedule, and each one lasts 60 minutes. The time goes to technical discussion and proposal review. It is the one meeting listed in the group's charter, whose initial version is dated 2026-04-21. The WG Leads decide meeting logistics and scheduling autonomously. As background for the discussion, the group works on interceptors, a proposed Model Context Protocol (MCP) primitive with validators that return pass/fail decisions and mutators that transform context payloads; SEP-1763 is the proposal that motivates it.